The manual setup of Claude Code for GitLab CI/CD (currently in beta) is recommended for production, and it suits teams that want a more controlled setup or need enterprise providers. Its first step is provider access. The Claude API needs `ANTHROPIC_API_KEY` stored as a masked CI/CD variable. Amazon Bedrock needs OIDC configured from GitLab to AWS, plus an IAM role for Amazon Bedrock. Google Cloud's Agent Platform needs Workload Identity Federation configured from GitLab to GCP.